**Worked example: a user asks for one more feature**

Imagine a founder with a live minimum viable product (MVP). In a feedback session, a user says, "this is great but I wish it could also...," and the founder likes the idea. The steps below apply advice from Anthropic's guide "The Founder's Playbook: Building an AI-Native Startup."

First, the founder interprets the remark personally. The Playbook keeps a human in the feedback collection loop because no tool can answer three questions. Is the request a core need or a nice-to-have? Does it come from this customer alone, or does it represent a segment? Is the missing feature the real problem, or is something going wrong upstream in onboarding?

Next comes a pressure test. The founder asks Claude whether the idea is genuine signal from users or the founder's own enthusiasm dressed up as product thinking.

Suppose the founder also notices that users stay engaged only after personal follow-up, incentives and frequent outreach. The guide's effort test describes such constant intervention as what retention requires before product-market fit. After fit, the product begins to do that work itself, and the Playbook treats the change from pushing to pulling as among the clearest signs of real change. This founder is still pushing.

If the data keeps failing to support the product, the Playbook does not call it failure. It sees the system working as designed and suggests using Claude to examine what the data says. One possibility is that the users who are not converting were never the right target, and that a better audience is present in the data but underweighted. Another is that the audience is correct and the value proposition needs adjusting through onboarding, messaging or core feature emphasis. The founder also keeps in mind that a more fundamental change may be required.